A wedding planner's venue-scouting agent on `claude-opus-5-6` keeps five sites open. To save effort, the developer reports only the tab in front and runs every action against it, whatever Claude asked for. Claude ends up reading one venue's prices while looking for another's.

A driver for the SDK browser toolset class (beta, Python and TypeScript) has three tab rules to follow:

1. The state report, returned from `_browser_state` (TypeScript: `browserState`), includes every open tab.
2. Whenever at least one tab is open, exactly one is marked active.
3. A member (browser action) that takes a `tab_id` operates on the tab that ID names.

Her shortcut broke the first and third rules. The API also places limits of its own on the `browser_state` report, so the report has to stay within those as well.